**Worked example: building a Rust project in an srt sandbox on Windows**

A developer uses the Windows alpha of the Anthropic Sandbox Runtime (srt) with the profile read grant, which makes listed profile directories such as `.rustup` and `.cargo` readable to sandboxed commands. She has set neither `RUSTUP_HOME` nor `CARGO_HOME`.

Her first sandboxed `cargo` run finds no toolchain, since rustup's shims need `RUSTUP_HOME`. She calls `windowsProfileReadEnv`, which returns `RUSTUP_HOME` as `%USERPROFILE%\.rustup` and `CARGO_HOME` as `%USERPROFILE%\.cargo`, because both directories exist and the grant reaches them. Had she set either variable to a place outside her profile, neither that place nor the default would have been offered.

With both variables passed to the command, cargo builds with `--offline` from what is already cached. It cannot add to the registry cache or install binaries, as the directory is read-only. The srt README calls this the intended trade: cargo downloads through the Windows TLS stack, which does not work under the sandbox token, so an empty writable cache in the sandbox account's profile would be no better.

An operation needing her registry token then fails, because `credentials` and `credentials.toml` are denied on the files themselves. A token in `config.toml` would have been readable instead.

Later she moves her cargo home elsewhere inside the profile and sets `CARGO_HOME`. Since the variable postdates the grant, the new location is not offered, and `srt-win profile status` reports this under `env_withheld`. At the next `srt-win profile grant`, the variable is read from that command's environment and recorded under `env_exclusions`, where it stays until the grant is forgotten, surviving later changes to the variable and `--replace-excludes`.